# Anatomy of a plugin marketplace validation report

When the Claude API's Validate Plugin Marketplace Archive endpoint (`POST /v1/organizations/plugin_marketplaces/validate_archive`) returns 200, the body is a report on whether an uploaded `.zip` of a plugin marketplace would synchronize into claude.ai. The endpoint is for Claude Enterprise organizations without HIPAA readiness enabled, and Claude Platform (Claude Console) organizations cannot use it. This sample shows all nine fields, with placeholder text in several of them:

```json
{
  "commit_sha": "9fceb02d0ae598e95dc970b74767f19372d61af8",
  "manifest_error": "manifest_error",
  "manifest_error_code": "marketplace_sync_manifest_not_found",
  "plugin_errors": [
    {
      "error": "error",
      "error_code": "marketplace_sync_plugin_missing_manifest",
      "name": "name"
    }
  ],
  "plugin_warnings": [
    {
      "name": "name",
      "warnings": [
        {
          "error_code": "marketplace_sync_zipball_symlink_dangling",
          "message": "message"
        }
      ]
    }
  ],
  "ref": "main",
  "total_plugin_count": 0,
  "type": "plugin_marketplace_validation_report",
  "valid": false
}
```

The findings come at three levels. The broadest concerns `marketplace.json`, the file that declares the plugins. `manifest_error` and `manifest_error_code` are set when nothing could be validated. In the sample the code is `marketplace_sync_manifest_not_found`, and it sits beside a `total_plugin_count` of 0 and a `valid` of false.

Next comes `plugin_errors`, with one entry for each plugin that a synchronization would skip entirely. An entry holds `name`, `error` (the reason) and `error_code` (the stable value to branch on), such as `marketplace_sync_plugin_missing_manifest`.

The mildest level is `plugin_warnings`, which nests one step deeper. Every entry gives a plugin's `name` and a `warnings` array, whose objects pair an `error_code` with a `message`. `marketplace_sync_zipball_symlink_dangling` is one such code. Warnings never make `valid` false.

Of the remaining fields, `type` is constant, `commit_sha` for an upload comes unverified from the archive's comment or is null, and `ref` is null for an uploaded archive even though the sample shows `"main"`.